Counsel for a buyer of a software startup has two doubts: whether the ownership records add up, and whether the company really owns its code. The diligence-issue-extraction skill in Anthropic's corporate-legal plugin has a standard extraction set for each. For corporate documents, it checks cap table accuracy along with outstanding options and warrants, board consent requirements for the transaction, stockholder agreement restrictions such as drags, tags and ROFR, and subsidiary structure and intercompany arrangements. For IP documents, it checks the ownership chain, asking whether assignments from founders and employees are in place. It also looks at open source in the product and its copyleft risk, which key IP is licensed rather than owned, and pending or threatened IP litigation. Each document read is checked against the set for its category.